**Q: I'm fairly new to all this and I'm wiring MCP tools into a Java app that calls Claude. Does Anthropic's SDK include any helpers for that, or am I on my own?**

The Anthropic Java SDK has had MCP (Model Context Protocol) tool helpers since version 2.32.0, released on 2026-05-13. Check that your dependency is at 2.32.0 or later before you look for them. The same release made two API additions: support for the cache diagnostics beta, and the `BetaManagedAgentsSearchResultBlock` types. If your code refers to those types or uses cache diagnostics, 2.32.0 is the minimum version for those as well. Cache diagnostics was a beta in that release.